**Claude Code's own `sshHostAllowlist`**

`sshHostAllowlist`, the list of hosts allowed for SSH remote sessions, exists as a Claude Code setting as well as a Claude Desktop one. Where users applied the Claude Desktop configuration locally, deliver the list through a Claude Code managed-settings file or an OS policy. An empty list turns SSH off on those devices:

```json
{
  "sshHostAllowlist": []
}
```

Don't substitute a word for the list. Claude Desktop 20.10192.0 or later reads a value such as `"none"` as a host's name.